Security for self-hosted sandbox environments in Claude Managed Agents (beta) follows a shared responsibility model. The architecture is likewise split between two sides. Anthropic keeps running the agent and stores skills and memory stores, while tool execution, files, and network egress stay in infrastructure you control. Tool inputs and outputs still pass to Anthropic's side so that the model can receive results.